Your application runs the tool loop itself, and you are deciding where on Claude Platform to look for async tools. The Claude Managed Agents feature of that name (beta, select models) is not the match, since it is a setting on a Managed Agents session in which Anthropic's servers run scripts that call the tools. For a self-run tool loop, the right choice is async tools on the Messages API.